Customers with an existing Anthropic commitment can draw it down through Claude API usage on a third-party platform, and pay-as-you-go is also an option. Either way, the first step is linking to the platform using Anthropic's hosted flow. The feature behind both payment options is linked billing, in beta on the Claude Platform.